**Q: My client for Claude Managed Agents on Amazon Bedrock waits for `session.status_idle` before prompting the user for anything. Is that fine for MCP consent requests too?**

No. Act on an `agent.mcp_elicitation` event (an MCP server's request for a person to sign in, consent or otherwise act) as soon as it arrives. `session.status_idle` comes only when every thread is idle, so with other threads still working, your user would be left unprompted while the tool call waits.

There is a thread-level signal you can correlate with. The waiting thread's `session.thread_status_idle` event has `stop_reason.type` set to `requires_action`, and its `stop_reason.event_ids` holds the id of the elicitation event. In this beta API, the right sequence is to show the request on arrival and then send `user.mcp_elicitation_response`.